# Memo to a product manager: what "make the phone agent faster" can mean on Claude Platform

You asked what options remain for the appointment-booking phone agent that runs on the Claude API. Two different goals hide in that request.

**Making the wait feel shorter.** Callers notice the silence when the agent starts a calendar lookup. Our application can speak a short holding phrase when a tool call starts, which covers the gap from our side. Streaming, thinking display (the `display` field that sets what streams while the model thinks) and eager input streaming belong to the same family: they alter the felt wait more than the real one. Please budget time for an eval, our quality test on real booking tasks, because these changes need one like any other latency change.

**Making the wait shorter.** A feature, model or setting qualifies as a candidate if it could give us one of five things:

- fewer calls to the model
- a shorter time to first token (TTFT)
- fewer output tokens
- faster output
- less time spent outside the model

**Where new candidates come from.** Engineering will scan the Claude Platform features overview and the release notes, reading the entries dated since our current model was released. For each find we will read its own documentation page and sort it by what it changes: a request and display setting (the model's abilities stay the same), a loop and output change (the model sees or writes something different), or a tradeoff (dollars, capability or answers exchanged for seconds). New options face the same eval rule as familiar ones. Our report will list the pages scanned and the span of dates read.